# On-call runbook: Claude API federation exchanges are failing

Use this runbook when a service that relies on Workload Identity Federation cannot trade its identity provider's JWT for an Anthropic access token at `POST /v1/oauth/token`.

**Step 1. Read the authentication history.** In the Claude Console, open https://platform.claude.com/keys/workload-identity?tab=history. For recent attempts, the page names the issuer and rule evaluated, the claims Anthropic inspected, and the validation step that failed. This usually makes steps 3 and 4 unnecessary.

**Step 2. Look for `jti_reused`.** That reason means the assertion (the JWT) was replayed. A JWT with a `jti` claim is good for one exchange, so the second submission fails. Common causes are a retry loop and a refresh that rereads a token which has not rotated. Change the service to obtain a new assertion for each exchange.

**Step 3. Decode what was sent.** If the JWT itself still needs debugging, run:

```bash
jq -rR 'split(".")[1] | gsub("-";"+") | gsub("_";"/") | @base64d | fromjson' <<< "$JWT"
```

Compare the output with the issuer and rule configuration in this sequence: `iss`, `aud`, `sub` and the rule's `claims` entries, then `exp`, `nbf` and `iat`.

**Step 4. Test the key source last.** The JWKS is the issuer's set of public signing keys, and the test depends on the issuer's `jwks.type`:

| Mode | Test |
| --- | --- |
| `discovery` | Fetch `<jwks.discovery_base or issuer_url>/.well-known/openid-configuration` over public HTTPS on port 443, then confirm that `jwks_uri` resolves. |
| `explicit_url` | Fetch the configured JWKS URL directly. |
| `inline` | Confirm that the issuer has not rotated its signing key since the keys were registered. |